**How does `/written-consent` in claude-for-legal sort requests, and when?**

The written-consent skill in the corporate-legal plugin places every action in one of two categories. One is labelled "Routine — direct precedent likely", which covers items such as appointing an officer. The other is labelled "Review flag — major one-off, outside counsel prudent", which covers items such as a merger or a new financing round. The skill tells Claude to make this classification in Step 1, before the Step 2 search for a prior consent to use as precedent. An action that lands in the review-flag category gets an outside counsel warning ahead of any drafting.